Claude Tag in Slack moved from beta to generally available on Team and Enterprise plans, a change listed in the Claude Code 2.1.345 changelog. An earlier release, Claude Code 2.1.341, had added a read-only level for github.com repositories to Claude Tag's admin settings. With that level set, Claude can read the repository from Slack but can't push to it or comment on it.